**`image.reference` and related values after copying Helm files**

`image.reference`, along with `image.tag` and `image.references`, can appear in the server or sandbox values files of self-hosted Claude Managed Agents on Kubernetes. During an upgrade, inspect each values file that you copied to the new archive. Wherever one of these three keys is set, change it to point to the new images. Left unchanged, it keeps the old images running, and Helm may still report that the upgrade succeeded.